**Questions and answers about the skills in Proxy Mail QA**

*How many skills come with the Proxy Mail QA plugin, and what are they called?*
There are six, each aimed at a different email-testing job: `mobile-sign-up-testing`, `marketing-email-testing`, `email-delivery-troubleshooting`, `auth-regression-pack`, `age-and-region-testing` and `account-email-audit`. The answers below draw on the plugin's Claude marketplace listing.

*Which skill goes through all of an app's account emails?*
That is the job of `account-email-audit`. It covers the invite, the email change, the password reset, the sign-in code or magic link (a sign-in link sent by email), and sign-up verification along with its resend. The audit works by triggering each of these in the app.

*Can the plugin test rules that depend on a user's age or location?*
Yes. The `age-and-region-testing` skill relies on Proxy Mail QA test accounts, each of which has either an exact age or a country. Ages such as under 13 and the teenage years are among the cases. With these accounts it tests the app's age gate, parental consent, content limited to 18+ or 21+, and country rules.

*Is promotional mail covered as well as account mail?*
It is, through `marketing-email-testing`, which handles marketing and offer emails. Its checks include welcome coupons and checkout, whether an offer is held to one per person, whether unsubscribing sticks, consent rules by country, and the timing of a welcome series.